Booking a desk at a coworking space takes a date form and then a drawn floor plan. A developer watching `claude-fable-5-1` handle both notices that it names elements on the form, then clicks by pixel on the plan, and considers forcing a single style.

That switching is how targeting works in the browser use tool (`browser_toolset_20260801`). Claude picks between element references (tags such as `ref_2` from `read_page` or `find`) and viewport coordinates according to what the page exposes, and both the prompt and the executor's returned content steer the pick.

On the form, which has a usable accessibility tree, references are preferable. They keep working through reflows and layout shifts that break pixel positions, and they reach controls that a pointer struggles to hit. The floor plan isn't described by the tree, so coordinates are the fallback there. The executor should support both.